**Q: My retrieval pipeline tends to write longer answers than my reference answers. I assumed a judge like the one in the Claude Cookbook RAG guide would fail anything that doesn't match closely. Would it?**

That isn't how the recorded run went. In the end-to-end evaluation of the Claude Cookbook "Retrieval augmented generation" guide (July 2, 2024), Claude 3.5 Sonnet acted as judge and graded on substance. A generated answer with extra detail or different wording was marked correct under two conditions: it contained the key information of the reference "Correct Answer", and it did not contradict that reference. One answer about Claude for Sheets added installation and API key setup steps and still passed, since it kept the essential point about copying a pre-made template.